**Q: Claude's Code Review flagged a bug on my PR and I've patched it locally. Can I get a second look before I push?**

Yes. Run the `/code-review` command in Claude Code from your own terminal:

```
/code-review
```

It performs its own review of your diff, separate from the findings that the hosted Code Review service (Team and Enterprise plans) posted on the pull request. Add the `--fix` flag to have the findings applied to your working tree:

```
/code-review --fix
```

The flag applies the findings of that local review. The hosted service itself posts findings only and doesn't push fixes, so pushing the corrected code remains your step.